At an online bookstore, a developer has just used `tar` to save the catalog files that an agent edited on a self-hosted Claude Managed Agents server. An archive file now exists, and she is ready to drop its contents into her project folder and archive the session.

Two checks come before that. First, confirm that the copy of `/workspace` printed no error. Second, list the archive's contents with `tar -tf` and confirm that the expected files appear in the listing. When she unpacks the archive, the destination should be an empty folder, so her project folder doesn't qualify.

The order matters because archiving a session can't be undone, and the session can lose its `/workspace` volume at the stack's next check, which can come at once. A flawed copy noticed after that point may have no original left to copy again.